No exact token count can be enforced through the setting that makes Claude's responses leaner or more thorough. A hard enough question draws some thinking even at the lower levels, just a smaller amount than a higher level would bring. This follows from the design of Claude Platform's effort parameter, which works as a behavioral signal. It is also the control to reach for when adjusting thinking depth on any Claude model that has adaptive thinking.